Centralized management in Claude Enterprise leaves each organization under the parent organization with its own members, roles, settings, and organization-level security controls. Those controls include IP allowlisting, tenant restrictions, and session duration. Holding a parent role doesn't grant access inside an organization by default. Compliance API keys are different: keys created at the parent can read data across organizations.